Claude Code 2.1.207 changed the default model on three cloud platforms: Amazon Bedrock, Vertex, and Claude Platform on AWS. On each of them the default became Claude Opus 4.8. Claude Code is Anthropic's agentic coding tool that runs in the terminal, and the changelog lists this switch under 2.1.207, the same release that made auto mode available without an opt-in on Bedrock, Vertex AI and Foundry.